**Q: Off switch for tools on a single request? Using Claude Opus 5.5, and I heard `tool_choice` is broken there.**

The off switch is `tool_choice` with type `none`, and it works on Claude Opus 5.5:

```json
{"type": "none"}
```

With that value, Claude cannot use tools for the request. What you heard is only half right. Opus 5.5 rejects the two values that force a call, `{"type": "any"}` and `{"type": "tool", "name": ...}`, with a 400. The other two values, `none` and the default `auto`, are unaffected. The same split applies to Claude Opus 5.6, Claude Sonnet 5.5 and 5.6, Claude Fable 5.1 and 5.2, and Claude Mythos 5.1 and 5.2.